**Hard-coding enums for the speed and geo filters: what belongs in them?**

*My client for Claude's organization usage report validates input before sending. I drafted `normal` and `fast` for speed, `us` and `global` for geo.*

Both lists need a fix. On `/v1/organizations/usage_report/messages`, the `speeds[]` filter accepts `standard` and `fast`, so replace `normal`. The `inference_geos[]` filter has three valid values: `global`, `us`, and `not_available`. You're missing the last, which targets models released before February 2026 (prior to Claude Opus 4.6 and Claude Sonnet 4.6), since those don't support the `inference_geo` request parameter.

```text
speeds[]=standard
inference_geos[]=global
```

These values apply to the legacy Usage and Cost API, supported for Claude Console organizations. New integrations should be built on the Usage and Cost Analytics API, currently in beta.